**`Install-Claude.ps1 -MsixPath` and `Add-AppxProvisionedPackage`**

`Install-Claude.ps1 -MsixPath <path to offline .msix>` is Anthropic's Intune script invocation that provisions the offline package of Claude Desktop on third-party (3P) on Windows, and it runs from the system account. In a same-version replacement, the administrator runs it right after removing the standard package. The alternative is this command, run from an elevated session at the same point:

```powershell
Add-AppxProvisionedPackage -Online -PackagePath <path to offline .msix> -SkipLicense
```